An associate installed a Claude for Legal plugin, asked it to review a vendor contract, and got comments that ignore her firm's usual positions and sound like anyone could have written them. The likely cause is skipped setup: the Claude for Legal README calls skipping setup the single most common reason a skill produces generic output, and it says to run the cold-start interview first.

The interview is invoked as `/<plugin>:cold-start-interview`, for example `/commercial-legal:cold-start-interview`. It writes a practice profile to this path:

```
~/.claude/plugins/config/claude-for-legal/<plugin>/CLAUDE.md
```

That profile is a plain-English file describing the team's playbook, escalation rules and house style. Every other skill in the plugin reads from it, which is why the review had nothing of her firm's to draw on until she ran the interview.